The colleague who built the marketing team's add-on has left, and Elena cannot find a working copy anywhere. She needs the actual contents of the release that her organization holds.

The Anthropic Python SDK downloads a plugin version's content with `client.organization.plugins.versions.download(version, *, plugin_id, **params)`.

```python
# client: an Anthropic Python SDK client
content = client.organization.plugins.versions.download(
    version,
    plugin_id=plugin_id,
)
```

The request is GET /v1/organizations/plugins/{plugin_id}/versions/{version}/content, and the result is a `BinaryAPIResponse`. That return type sets it apart from `versions.retrieve`, which calls the same path without `/content` and returns a `PluginVersion` object. Elena passes `version` positionally and must name `plugin_id`, since it is keyword-only. To see which versions exist, she can first call `client.organization.plugins.versions.list(plugin_id)`.